**What is the `block.AsAny().(anthropic.TextBlock)` line doing in Go code that reads Claude batch results? New to this SDK.**

It picks out the text blocks of a response. When a request in a Message Batches API batch succeeds, its result is an `anthropic.MessageBatchSucceededResult`, and the response sits in `r.Message`. The `Content` field there is a list of blocks, so the code loops over it and asks of each block whether it is an `anthropic.TextBlock`:

```go
switch r := result.Result.AsAny().(type) {
case anthropic.MessageBatchSucceededResult:
    for _, block := range r.Message.Content {
        if text, ok := block.AsAny().(anthropic.TextBlock); ok {
            fmt.Printf("[%s] %s\n", result.CustomID, text.Text)
        }
    }
}
```

When `ok` is true, `text.Text` is the text that Claude wrote. Blocks of any other type leave `ok` false and are skipped.